An outer interval has to bracket the inner work it caused, which gives a way to cross-check neighbouring layers of a job, build or request. The layers run from the outside in: caller, scheduler or control plane, worker, child tasks, deliberate waits and retries, external dependencies. Every role the subject has becomes a lane, labelled in the subject's own words and built from that layer's primary source, with the sources stated; a missing role is never drawn as an empty lane. This is the "lanes first" step of the time chart in Anthropic's claude-tag-oncall plugin.